**`updateMeetingSetting` and language values on Android**

`updateMeetingSetting` carries a warning in the React Native troubleshooting guide for the Zoom Meeting SDK, which is part of the Zoom plugin in Anthropic's knowledge-work-plugins repository. Under the heading "Android language crash risk", the guide tells developers to avoid passing partial or invalid language values to it. The warning is specific to Android, and the guide describes the crash as a risk.